`ANTHROPIC_API_KEY`, when set in the same process as a Linked billing customer's OAuth access token (Claude Platform OAuth, beta), is handled in three ways, depending on the client:

* The `ant` CLI, and an Anthropic SDK client that reads the token from `ANTHROPIC_AUTH_TOKEN`, send the key in place of the token.
* An SDK client that was given the token when it was built sends only the token.
* Other clients can send both.

The token is the credential that can bill only one customer. Once the key goes out, the Claude API request isn't limited to that customer.